**Quick way to estimate how noisy my Claude eval's pass rate is?**

Use the approximation `1/sqrt(n·reps)`, where n is the number of cases in the eval and reps is how many times each case is run. The result is the noise floor of a pass-rate score for your Claude-powered application.

```
25 cases × 2 reps = 50 runs
1/sqrt(50) ≈ 0.14, or about ±14 points
```

With that setup, a five-point rise after a prompt change sits well inside the noise, so the eval can't resolve it. Both cases and reps appear under the square root, which means adding either one lowers the floor. It also means halving the floor takes four times as many total runs. The formula is an approximation and applies to pass rates.